**Porting notes: moving a multi-customer service from Claude Platform on AWS to Claude Models on Google Cloud (Anthropic managed)**

The service keeps one workspace (a grouping of API resources inside an organization) for each customer. These notes record what carries over and what changes.

**Unchanged.** On both platforms, the cloud provider's identity and access management (IAM) controls who can call the API in a workspace. Neither platform has you assign workspace members or workspace roles, even in the Claude Console, so there is no member list to migrate.

**Request routing.** On AWS, our client names the workspace in the `anthropic-workspace-id` header. On Google Cloud, the request names its workspace in the base URL, so the code that sets the header becomes code that chooses a base URL.

**Permission scope.** Our AWS IAM policies name a workspace's Amazon Resource Name (ARN) and grant or deny access to that single workspace. Google Cloud IAM roles are granted on the project, and a role applies to every workspace in that project.

**Customer separation.** With ARN-based policies, each IAM principal on AWS can be limited to one customer's workspace. That limit has two gaps: a Claude Console session covers the whole organization, and some Console pages bypass IAM checks. After the move, separation between customer workspaces depends on our application sending the right workspace ID.

| Topic | AWS | Google Cloud |
| --- | --- | --- |
| Workspace named in | `anthropic-workspace-id` header | Base URL |
| IAM attaches to | Workspace ARN | Project |
| Per-customer separation | IAM policies | Application's workspace ID |

**Action item.** Add tests to the function that maps a customer to a workspace ID before the cutover.